**Q: What exactly gets locked down if we adopt the strict example settings for Claude Code, and is sandboxing part of it?**

A: The file `settings-strict.json`, a community-maintained example in the `examples/settings` folder of anthropics/claude-code, applies six restrictions according to the folder's README:

- It disables `--dangerously-skip-permissions`.
- It blocks plugin marketplaces.
- It blocks user- and project-defined permission `allow` / `ask` / `deny` rules.
- It blocks user- and project-defined hooks.
- It denies the web fetch and search tools.
- It makes the Bash tool require approval.

Sandboxing is not part of it, because `settings-strict.json` does not require the Bash tool to run inside a sandbox. The README warns that the examples may be unsupported or incorrect.